`ant auth login` opens the terminal sequence for a first run of the Anthropic Terraform provider (beta). It stores your login in a profile, meaning a named configuration file, and the provider uses that profile. An export of the organization ID and three Terraform commands follow:

```bash
ant auth login
export TF_VAR_organization_id="00000000-0000-0000-0000-000000000000"

terraform init
terraform plan
terraform apply
```

Replace the zeros with your own organization ID. An exported `ANTHROPIC_API_KEY` or `ANTHROPIC_AUTH_TOKEN` overrides the login, so `unset` it first.